A community theater's box office assistant sends Claude the same house rules for a whole season, plus a seating and showtime summary that staff regenerate every morning. The developer wants the morning update to stop throwing away reuse of the rules.

Prompt caching in the Claude Messages API allows up to 4 breakpoints, which are blocks marked with `cache_control`. Several are useful when sections change at different frequencies, such as tools that rarely change and context that updates daily, or when you want more control over exactly what is cached. In the Python SDK:

```python
client = anthropic.Anthropic()

response = client.messages.create(
    model="claude-opus-5-6",
    max_tokens=1024,
    system=[
        {"type": "text", "text": house_rules, "cache_control": {"type": "ephemeral"}},
        {"type": "text", "text": todays_shows, "cache_control": {"type": "ephemeral"}},
    ],
    messages=[{"role": "user", "content": question}],
)
```

The breakpoints themselves cost nothing extra. If a top-level `cache_control` for automatic caching is added, it takes one of the 4 slots, and the API returns a 400 error when 4 explicit breakpoints already exist.